**For routine web lookups where a few runs get very pricey, does handing work to a cheaper Claude model help?**

It did in one narrow test on BrowseComp, a browsing benchmark. Anthropic had a Claude Fable 5 orchestrator delegate to one Claude Sonnet 5 worker on 10 problems:

| Cost per run (USD) | Orchestrator | Fable 5 alone |
| --- | --- | --- |
| Average | $6.45 | $11.99 |
| 90th percentile | $12 | $33 |
| Most expensive | $42 | $84 |

Read this with care. The 10 problems were chosen because both configurations had already solved them, and the delegated runs are the same ones used for that selection. Delegated figures also carry a measurement band of about 20%.